**I was about to add the Papers with Code plugin to Claude, and I assumed it's just one connection to the website and nothing else. Have I got that right?**

Not quite. The Papers with Code plugin in the Claude marketplace lists two components under "What's included." The first is Paperswithcode, which connects to paperswithcode.co, so that is the connection you had in mind. The second is pwc-mcp, which is described as providing Papers With Code MCP tools for working with AI/ML papers. Adding the plugin therefore gets you a pair: Paperswithcode for the link to paperswithcode.co, and pwc-mcp alongside it.